**Does search results' data-handling status follow the blocks into every API?**

*Since `search_result` blocks work in both the Messages API and Managed Agents, I assumed their ZDR and HIPAA eligibility is stated for both.*

That assumption goes too far. Claude's search results feature, which lets Claude cite content you supply in `search_result` blocks, has one applicable endpoint for data handling: `/v1/messages` with a `search_results` source. For requests of that kind, the feature is eligible for HIPAA readiness and eligible for zero data retention (ZDR), with the ZDR side subject to restrictions on Covered Models. Managed Agents does accept these blocks in tool results on some platforms, but accepting a block is a matter of availability, and `/v1/messages` remains the only endpoint listed for these two eligibilities.